A marketing agency connects Claude to its asset library and let the installer generate the certificates. The install was given the wrong identifier, and the administrator sees that the intended destination already lists two active authorities left over from earlier experiments.

When the setup component of a Claude Enterprise MCP tunnel created the certificate authority (CA), the correct tunnel must offer two things: room for that CA under the tunnel maximums, and a setup token.

Room comes first. An Owner looks under **Certificates** on the correct tunnel's page in claude.ai. Two other CAs that aren't revoked, as at this agency, mean that an unused certificate has to be revoked on that tunnel. The developer then asks the Owner for a setup token on the same tunnel. On Helm, the token is stored in a Secret named `tunnel-setup`. The steps for installs that supplied their own CA don't apply here.